**How an MCP server connection gets its token in Claude Managed Agents**

Authenticating an agent to an MCP (Model Context Protocol) server has exactly one route in Claude Managed Agents: storing a credential in a vault. The developer does not add the token to each connection, because the platform injects it whenever the agent connects to the server that the credential belongs to. The credential is of type `mcp_oauth` or `static_bearer`, and the link between credential and server is the server's URL, recorded in the credential's `mcp_server_url`.